**The "Rate chats" toggle**

The "Rate chats" toggle is the control that changes the "Rate chats" setting for an organization on a Claude Team or Enterprise plan. Using it changes whether the organization's members can submit thumbs up / thumbs down feedback to Anthropic. A Primary Owner or an Owner of the plan is the person who operates the toggle.